`DELETE` requests are one of two cases in which the Anthropic TypeScript SDK discards an undocumented parameter without any notice. The other is a call that has no query or body parameters of its own, such as `client.messages.batches.retrieve()`. To send the value anyway, use the `query` or `body` request option in the last argument:

```typescript
await client.messages.batches.retrieve(id, {}, { query: { baz: "value" } });
```

Both options overwrite: `query` replaces the method's query parameters, and `body` replaces the whole body.